Text written for a model that an application stopped using often stays in its prompts, because each Claude model generation responds differently and earlier fixes linger after the switch. Similar leftovers tend to sit in tool descriptions and skills, which makes those worth checking too. The way to clear them out is a prompt audit against the current model, done now and again at every change of model. It counts as a free cost lever on Claude Platform: spend goes down and quality is not traded away.